Warp offers benchmarking and evaluation of agents, according to its Claude Marketplace listing. A team can test agents on its own tasks, compare models and harnesses against one another, and measure three things: cost, quality and performance. Since Warp says teams can use any model or agent harness on its platform, there are multiple options for such a comparison to cover.